Sign-ups for a trade association's annual meeting have been arriving all week. The membership officer wants to greet only the newest arrivals, and only those coming from one city, instead of emailing the whole list.

Running a campaign to new registrants is a listed use of the RSVPify connector, which lets Claude act in the RSVPify event operations platform. In the example prompt on its Claude marketplace listing, the campaign is a welcome email, and Claude is asked to draft it for "everyone who registered in the last 48 hours" who is also traveling from New York.

The audience in that example is selected by two conditions together: how recently a person registered and where the person is traveling from. The officer can phrase her request likewise, giving her own time window and city and asking Claude for the draft.